**Reading the inference region of a Bedrock agent in Terraform**

The geographic region for model inference of a Managed Agents agent on Amazon Bedrock can be read through the Anthropic Terraform provider, but not configured through the same attribute. If no region is set there, the workspace's `default_inference_geo` is what requests use. The string in question is `inference_geo`, one of the read-only attributes in the `model` block of the `anthropic_beta_bedrock_agent` resource.